**Q: The host serving my MCP icon doesn't report a useful content type. Can I tell the client what kind of image it really is?**

Set `mimeType` on the icon. In the Model Context Protocol (MCP) 2026-07-28 schema, the `Icon` type describes an icon for display in a user interface, and its optional `mimeType` string is an override for cases where the MIME type of the icon's source is missing or generic. Example values are `"image/png"`, `"image/jpeg"` and `"image/svg+xml"`.

```json
{
  "src": "https://example.com/icon",
  "mimeType": "image/png"
}
```

Here `src` is the required URI of the icon, and `mimeType` states that the image is a PNG. An `Icon` without `mimeType` is still valid.